The Claude Team plan for scientists is a discounted way for academic and non-profit research groups and labs to get a Claude Team subscription plan. Only verified research groups receive the discount, and Anthropic offers it to a limited number of groups. A group's final pricing is confirmed after verification at sign up. Terms apply, and they are published at anthropic.com/legal/team-plan-for-scientists-terms.